Some MCP servers must touch the user's local machine, and their users may not have Node or Python. Packaging such a local stdio server with its runtime, as an MCPB bundle, lets those users install it anyway. In Anthropic's `mcp-server-dev` plugin, the skill that produces this package is `build-mcpb`.